**Should I follow the Claude Enterprise or the Claude Platform steps for CMEK? We reach Claude through Claude Models on Google Cloud (Anthropic managed).**

Follow the Claude Platform steps. Claude Models on Google Cloud (Anthropic managed) has no procedure of its own for adding and attaching a Google Cloud KMS key as a customer-managed encryption key (CMEK). In the Claude Console, you add the key under **Encryption keys** on the Data retention page, click **Verify**, and then attach the key to a workspace, which can't be undone.

Two details of access differ. You open the Claude Console from Google Cloud, and you need the `roles/claude.admin` IAM role where Claude Platform calls for Organization Admin.